**How to look for hourly work with the Snagajob plugin in Claude**

These steps follow a job hunt from setup to application using the Snagajob plugin, which brings Snagajob's hourly job listings into a conversation with Claude.

1. **Add the plugin.** Go to its page in the Claude marketplace, claude.com/marketplace/plugins/snagajob, where the listing is headed "Snagajob" with the line "Find your next job." Select "Add to Claude." The button opens in a new tab.

2. **Run a search.** Ask for hourly or part-time jobs near you. You can search by a job title, by a location or by an industry.

3. **Narrow the results.** The filters are location, industry and job type. The listings you browse come from employers actively hiring near you.

4. **Read the details in the chat.** For a job that interests you, view the job details, the pay, the hours, the shift information and the details about the employer. All of this is shown in the conversation.

5. **Apply on Snagajob.** The application is made on Snagajob itself. When you are ready, head there from the chat; the marketplace listing describes this step as "Jump to Snagajob to apply in seconds."

Steps 2 through 4 take place without leaving the chat, and step 5 is the point at which you move over to Snagajob.